If a Claude API key stopped working at the point when a person left or was removed from the organization, that matches the behavior of a personal key. Requests sent with this type of Developer API key are made as that person, with that person's roles. While the owner remains a member, the key's reach is one workspace or each workspace in which the owner's role permits API use.